`Variant.id` is the one required field on a `Variant`, the object describing a single compared version in a hillclimb/v2 `state.json`. It is a string, with values such as `"baseline"` or `"v1"`. Ten further fields exist and every one may be left out: `label`, `description`, `target`, `change_rationale`, `diffs`, `model`, `suspicious`, `errors`, `metrics` and `paired`. The renderer that produces `report.html` shows what is present and hides what is absent.

```json
{ "id": "v1" }
```

That object is a complete variant.